MYOB, when it is used with the `month-end-prep` skill in Anthropic's small-business plugin, supplies the profit and loss report (P&L) and the AR/AP balances, meaning accounts receivable and accounts payable. It does not supply bank balances. Because of that limit, the skill takes the bank side of the month-end close from a bank statement. The MYOB mapping is in `reference/v2_sources.md`.